# Four Shortcuts and Their Replacements in tax-season-organizer

The gotchas.md file of the tax-season-organizer skill, part of Anthropic's small-business plugin, pairs each bad pattern with a good one for Claude to follow. Four pairs are compared here, two on tax estimates and two on 1099 contractor reporting.

| Topic | Bad pattern | Good pattern |
|---|---|---|
| Calculation base | Apply 22% to gross revenue | Apply the bracket rate to net profit after the self-employment (SE) tax deduction |
| Presenting an estimate | Give a dollar figure alone | Give the figure with its assumptions |
| Similar payee names | Auto-merge them | Flag likely duplicates for human review |
| Vendor named "Inc." | Exclude it automatically | Flag it for the accountant with a note |

On the calculation base, the file's made-up case multiplies USD 120,000 of gross revenue by 22% to get USD 26,400 and marks the result "wildly wrong." Expenses must come out first to reach net profit, and the SE tax deduction comes out next.

An estimated quarterly payment should name the federal bracket, the business structure (sole proprietor, for instance) and whether prior-year safe harbor data was available. It should also state that state taxes are not included and the QBI deduction is not applied, and direct the user to review it with an accountant.

"Bob Smith" and "Robert Smith Design LLC" illustrate the payee problem. They might be separate people, or the same person's sole proprietorship versus LLC, so Claude lists each amount and the combined sum for confirmation before filing.

"Smith Consulting Inc." illustrates the corporate case. The file describes corporations as generally exempt from 1099-NEC requirements but names S-corps and some professional corporations as exceptions, so the accountant confirms the vendor's status.